**One scope or two for reading and removing claude.ai projects?**

*So I'm building a small tool on the Compliance API. It fetches a claude.ai project with its chats and files, and sometimes it deletes them afterward. Will the scope that lets me fetch also let me delete?*

Reading and deleting use separate scopes, both on a Compliance Access Key, which a primary owner or organization owner creates in claude.ai:

- `read:compliance_user_data` retrieves claude.ai chats, files, and projects.
- `delete:compliance_user_data` deletes them.

A tool that does both jobs needs both scopes. You can confirm what a key holds in the **Scopes** column of the **Keys** section on the API settings page in claude.ai. A call beyond the key's scopes gets a 403 whose message starts with `Missing required scopes`. Console Admin API keys don't cover these endpoints.